**`CLAUDE_CODE_FORCE_SESSION_PERSISTENCE`**

`CLAUDE_CODE_FORCE_SESSION_PERSISTENCE` is an environment variable for nested use of Claude Code. Set to `1`, it makes Claude Code save an interactive session and its prompt history as usual when that session is started inside another Claude Code session. Set it before launching the inner session.

```bash
export CLAUDE_CODE_FORCE_SESSION_PERSISTENCE=1
claude
```